**Conversation history in a resumed Claude Code session**

Conversation history is one of the things Claude Code restores when it loads a session from its transcript. It consists of the messages, the tool calls, and their results. For a session that was compacted, Claude continues with three parts: the summary from the last compaction, the messages which that compaction left unsummarized, and every message since then.